**Worked example: file in, custom tool result out (Managed Agents, PHP)**

Suppose a Claude Managed Agents session should work on `data.csv` and call a test-running tool that the application implements itself. The agent and environment already exist as `$agent` and `$environment`, and the code uses PHP SDK 1.0.0 or later.

Setup begins with the upload. `$client->files->upload` accepts a `FileParam` built from an open handle and a content type, and `$file->id` identifies the stored file. That ID then goes into a file resource on the beta session create call, where `mountPath` sets the mount location.

```php
use Anthropic\Beta\Sessions\BetaManagedAgentsFileResourceParams;
use Anthropic\Core\FileParam;

$file = $client->files->upload(
    file: FileParam::fromResource(fopen('data.csv', 'r'), contentType: 'text/csv'),
);

$session = $client->beta->sessions->create(
    agent: $agent->id,
    environmentID: $environment->id,
    asyncTools: ['type' => 'enabled'],
    resources: [
        BetaManagedAgentsFileResourceParams::with(fileID: $file->id, mountPath: '/data.csv'),
    ],
);
```

Later the agent requests the custom tool, and an `agent.custom_tool_use` event arrives. Its `evaluated_permission` determines the next move: `deny` means the application does nothing with the call, neither running nor answering it, and `ask` means confirmation comes before execution. In this example the call has been cleared, the tests have run, and the application reports the outcome.

```php
// $event is the agent.custom_tool_use event
$client->beta->sessions->events->send(
    $session->id,
    events: [
        [
            'type' => 'user.custom_tool_result',
            'customToolUseID' => $event->id,
            'content' => [['type' => 'text', 'text' => 'All 42 tests passed.']],
        ],
    ],
);
```

Two IDs link the steps: `fileID` ties the mount to the upload, and `customToolUseID` ties the result to the event that requested it.